**Walking through a telemetry destination's whole workspace list**

Reading every workspace on a telemetry destination's list can take several Claude API requests. Send the first `GET /v1/organizations/telemetry_destinations/{destination_id}/workspaces` with no cursor, take the `next_page` value from the response, and pass it unchanged on the following request. Stop once `next_page` comes back null, which marks the final page. The opaque cursor travels in the optional `page` query parameter of List Telemetry Destination Workspaces, a beta endpoint.